**Tracking a command's changes inside its own file**

A maintainer who wants the history of a Claude Code slash command to travel with the command can write that history into an HTML comment in the command's Markdown file. Such a comment states the current version, the date of the last update and the author. It then lists releases by date and ends with migration notes, deprecation warnings and known issues. The labels are:

```
VERSION:
LAST UPDATED:
AUTHOR:
CHANGELOG:
MIGRATION NOTES:
DEPRECATION WARNINGS:
KNOWN ISSUES:
```

This layout comes from `documentation-patterns.md`, a reference file of the command-development skill in the plugin-dev plugin of anthropics/claude-plugins-official.